**Q: With a templated MCP resource URI like `file:///{path}`, how does my handler get `path`?**

In the Model Context Protocol (MCP) TypeScript SDK, import `ResourceTemplate` from `@modelcontextprotocol/sdk/server/mcp.js` and pass an instance to `server.registerResource` in place of a fixed URI. The template variables arrive as the handler's second argument:

```typescript
import { ResourceTemplate } from "@modelcontextprotocol/sdk/server/mcp.js";

server.registerResource(
  "file",
  new ResourceTemplate("file:///{path}", { list: undefined }),
  { name: "File", description: "Read a file from the workspace" },
  async (uri, { path }) => ({
    contents: [{ uri: uri.href, text: await fs.readFile(path, "utf8") }],
  }),
);
```

In Python's fastmcp, the template goes in the decorator and the variable becomes a function parameter:

```python
@mcp.resource("file:///{path}")
def read_file(path: str) -> str:
    return Path(path).read_text()
```

These examples appear in the `build-mcp-server` skill of the `mcp-server-dev` plugin (anthropics/claude-plugins-official).